**Q: My MCP server sometimes needs one more detail from the person using the app. Can a server ask the user for something?**

Yes, through a feature called Elicitation. In version 2026-07-28 of the Model Context Protocol (MCP) specification, Elicitation covers server requests for additional information from users.

Note the direction. Resources, Prompts and Tools are features that servers offer to clients, whereas Elicitation is a feature that clients, the connectors within the host LLM application, may offer to servers. Since clients may offer it, your server shouldn't assume that every client does. When the client your server is talking to offers Elicitation, that is the feature for requesting the missing detail from the user.